`/commit-push-pr` is the command in Anthropic's Commit Commands Plugin for Claude Code that commits, pushes and opens a pull request (PR) in one step. The plugin's README advises using it when you are ready to create a PR, after ensuring that all changes are complete and tested. Claude analyzes the full branch history to write the PR description, and the README recommends reviewing that description and editing it if needed.